The Usage and Cost API (legacy, for Claude Console organizations) is not a real-time feed. After an API request completes, its usage typically takes up to about 30 minutes to appear, and the delay can be longer. Data is aggregated into time buckets, and a bucket is returned only once it has ended, so the UTC minute, hour or day in progress is always omitted. A bucket that closed within roughly the last 30 minutes can be incomplete or empty until its usage arrives.